**Decision guide: custom visual or artifact in Claude?**

Claude's custom visuals and artifacts differ mainly in how long they last. A custom visual is a diagram, chart or interactive visual that Claude builds from scratch for one specific question and renders inline in its response when a visual would explain something better than text. An artifact is persistent and shareable from the start.

| Your need | Better fit |
|---|---|
| Understand an idea while you are discussing it | Custom visual |
| Build a tool or an app that persists | Artifact |
| Produce a document to share | Artifact |

**Choose a custom visual when the aim is to think in the moment.** It persists only if you choose to keep it. The feature is in beta and is available to all Claude users on web and desktop, in chat and Cowork.

**Ask Claude to create an artifact when the result has to last.** A tool, an app or a shareable document belongs in an artifact.

**Check the sharing limits before relying on a custom visual for an audience.**

- In a shared chat, the visual renders for the recipient on web and desktop only, and the recipient has to be logged in to view it.
- In Cowork, a share link does not show the visual to others, because Cowork sessions run locally.
- Claude for iOS and Claude for Android do not render custom visuals.